Before modifying any code, a secure agentic coding tool displays the changes it plans to make and asks for approval, which keeps its work transparent. Code and queries, meanwhile, travel over encrypted APIs straight to the AI models, with no intermediary servers along the way. These are elements of enterprise-grade security as Anthropic's Code Modernization Playbook describes it.